"The service already has an API, so why add another layer?" a senior developer asks while planning a Claude-based support tool. He is comfortable making API calls and doubts that anything in between would save him time.

The saving from Model Context Protocol (MCP) lies in the tool definitions. For Claude to use a service, it needs tools, each made of a schema and a function. A developer who calls the API directly has to author those tool definitions on his own. An MCP server, which is a specialized interface to an outside service, provides the tool schemas and functions already defined. By connecting his application to an MCP server for the service, the developer skips that implementation work. If he chooses direct API calls, writing every schema and function remains his job.